No redirect URIs to set up, no user interaction, credentials that stay on the server and one token for every account operation: these are the points that the partner-built Zoom plugin for Claude counts in favor of Zoom's S2S (Server-to-Server) OAuth flow, under the labels "Simple", "Secure" and "Account-wide". Its OAuth guide adds a warning alongside them, which is that S2S issues no refresh token, so an expired token has to be replaced by requesting a new one.